An IT administrator at a design agency removed a finished project channel's Claude data last week, yet entries for Claude's outbound requests from that project still show up in the export she downloads. She wonders when they will disappear.

Those entries are Claude Tag network events, listed in the **Network events** export on the **Activity** page, and they follow their own timeline. If the organization has a data retention period that applies to network events, Anthropic deletes each event after that period or after 7 days, whichever is later, so a shorter period still leaves events for 7 days. Without such a period, Anthropic can keep them until the organization is deleted.

Deleting a session through the Compliance API, available on the Enterprise plan with a delete endpoint in beta, can delete that session's network events sooner. Other ways of deleting a session can leave its events in place.